**Briefing: what the Similarweb plugin offers a competitive research team**

**Who it is for.** The Claude marketplace listing for the Similarweb plugin addresses the marketer, the analyst, the investor and the strategist. Its claim to these users is that they can turn competitive questions into answers instantly and get real-time insights without switching tools.

**What a request looks like.** The listing illustrates use with two prompts about named brands. One asks, "What keywords is Adidas ranking for?" The other reads, "Show me Nike's traffic sources breakdown". The first concerns keywords and the second concerns traffic sources.

**Advertising.** Two of the plugin's tools relate to advertising. They are `get-websites-ppc-spend` and `get-website-analysis-ad-networks-agg`.

**Segments.** Another pair is named for segments: `get-segments-traffic-and-engagement` and `get-segments-traffic-sources`. The second shares the phrase "traffic sources" with the Nike prompt, as does a separate website tool, `get-websites-traffic-sources`.

**Site content and pages.** A team that studies the contents of a competitor's site has four tools to note. Subdomains and technologies appear in the names `get-website-content-subdomains-agg` and `get-website-content-technologies-agg`. Folders and popular pages appear in `get-pages-leading-folders-agg` and `get-pages-popular-pages-agg`.

**Scope of this briefing.** The advertising, segment, content and page tools named under those headings come to eight. The plugin also has tools for website traffic and ranking, for audiences and for mobile apps.